**Growing or shrinking an agent's toolset mid-run**

Toolsets rarely stay still: an MCP server comes online, a plugin connects, or a tool has to be withdrawn. On Claude models with preserved thinking, Claude Sonnet 5.6 included, rewriting the non-deferred entries of `tools` to match would invalidate the conversation's thinking, so that parameter is resent unchanged. The change travels at the end of the conversation instead, inside an appended system message, and the request includes the beta header that matches the case. The block in that message is `tool_addition` for a tool that arrives and `tool_removal` for one that leaves.